# Questions and answers: Haiku and the Claude Code advisor

The advisor is a second model that Claude consults at key moments in a Claude Code task. It is deprecated, and it requires the Anthropic API, Claude Platform on AWS, or Claude Models on Google Cloud (Anthropic managed).

**Why pair a Haiku main model with an Opus advisor?**
This pairing gives you the lowest-cost main model together with strong planning. The cost lands above Haiku alone and below what you would pay by switching the main model to Sonnet or Opus.

**How do I name the advisor?**
Use an alias or a full model ID. The aliases are `fable`, `opus` and `sonnet`, and each resolves to Claude Code's default version for that family. A full ID goes in the same place:

```json
{
  "advisorModel": "claude-opus-5-5"
}
```

**Can Haiku be the advisor?**
It depends on the version. Haiku 4.5 can call an advisor but can't serve as one. Haiku 5.5 can serve as one, set as `claude-haiku-5-5`, on Claude Code v2.1.293 or later.

**Does every Opus version advise every Haiku version?**
No. A Haiku 4.5 main model accepts Opus without a version limit, while a Haiku 5.5 main model needs Opus 4.7 or later.

**What happens if the API refuses my pairing?**
Claude Code resends the request with the advisor removed, and the conversation carries on with no error message and no advisor calls. Picking another model with `/advisor` doesn't help immediately. That choice takes effect after `/clear` or `/compact`, and in new sessions.